**Archiving: which sessions and why**

Archiving is the step that deals with sessions created before an agent was changed to require approval. Agent updates in Claude Managed Agents on Amazon Bedrock (beta) don't reach existing sessions, so setting `{"type": "always_ask"}`, the policy that makes each call wait for approval, has no effect on them. Two groups need archiving: each existing session of the agent itself, and each existing session of a coordinator, the multiagent type, that lists the agent. Start a new session in place of each archived one.